**Q: My understanding is that Gradient Labs built a general-purpose support tool for any industry and happened to pick up finance clients. Is that so?**

No. Anthropic's case study says that Gradient Labs chose to focus specifically on financial services instead of building a generic solution. The company had a deep understanding of the regulatory requirements in that sector, and the case study gives two examples: detecting vulnerable customers and preventing unauthorized financial advice. Knowing those requirements allowed Gradient Labs to build appropriate guardrails into its AI customer support platform from the start.